**We already use server-managed settings for Claude Code. Can I just paste my `managed-mcp.json` contents in there and skip touching each laptop?**

No. `managed-mcp.json` is a standalone file, so it cannot be delivered through server-managed settings. It has to be written to a system path on the machine, which takes administrator privileges and is usually handled by device management tooling.

If you want to deliver MCP (Model Context Protocol) servers through managed settings instead, use `managedMcpServers`. The trade-off is that it comes without exclusive control: every user gets the remote servers you list and also keeps their own. If you need the servers users configure in Claude Code to stop loading in favor of your fixed set, deploy the file.